Farid leads a small team building a translation workflow. He asks whether their agent can be allowed to get input from a second model during a session, and whether that can be switched off for another agent.

Both are covered by the multiagent advisor setting in the beta Claude Managed Agents API. It controls whether the session's primary thread can consult an advisor model. The setting is a choice between an enabled variant and a disabled variant.

For parameters, the type is `BetaManagedAgentsMultiagentAdvisorParams`, which is either `BetaManagedAgentsMultiagentAdvisorEnabledParams` or `BetaManagedAgentsMultiagentAdvisorDisabledParams`. The matching type without the suffix, `BetaManagedAgentsMultiagentAdvisor`, is either `BetaManagedAgentsMultiagentAdvisorEnabled` or `BetaManagedAgentsMultiagentAdvisorDisabled`. Farid picks the enabled parameters for the first agent and the disabled parameters for the second. The setting is defined in terms of the primary thread of the session.